If a Microsoft Foundry application needs application-triggered conversation summaries from Claude Opus 5.6, Opus 4.7, Opus 4.6, Sonnet 4.6, or a version 5.2, 5.1 or 5 Claude Fable or Claude Mythos model, the hosting choice matters. Those ten models are listed for Foundry hosted on Anthropic and are absent from the list for Foundry hosted on Azure. Claude Mythos Preview isn't listed for either one. The feature in question is on-demand compaction, a Messages API beta that uses the `compaction` parameter.